**Briefing: Where Gradial was extending its use of Claude**

**Company.** Gradial is a North American software startup. Its AI-native platform executes the operational work that lies between a marketing brief and a live campaign for enterprise teams, and its AI agents handle content authoring, asset tagging, governance, QA (quality assurance) and AI search optimization.

**Direction of expansion.** Anthropic's customer case study, "Gradial scales enterprise marketing execution with Claude Opus 4.7," reported that Gradial was expanding Claude's role across its execution stack. Three areas were singled out:

1. Campaign execution
2. Cross-channel content optimization
3. Generative Engine Optimization

**The third area.** Generative Engine Optimization is the work in which Gradial helps brands structure their web content for two audiences: the human visitors who read a page and the AI models that reference it. Execution is built in.

**What the CEO said about reasoning.** Doug Tallmadge, co-founder and CEO of Gradial, linked the range of work the company can automate to the quality of a model's reasoning. His words in the case study were: "The better the model's reasoning, the more complex the tasks we can automate." He also said, "Workloads that weren't feasible previously became possible." The case study placed these remarks alongside its statement that the scale of what was possible had grown rapidly as Claude's reasoning capabilities improved with Opus 4.6 and 4.7.

**Architecture note.** Gradial is multi-model. Its orchestration engine breaks a marketing job into subtasks and routes each one to the best-fit model for that customer's context, and Claude often handles the tasks that require detailed instruction-following.